**A re-enabled model that Claude Code still avoids**

Your administrator turned a current default model back on in Google Cloud's Agent Platform (formerly Vertex AI), yet Claude Code isn't using it. The startup checks, which test whether the project can invoke each planned model, may have recorded the earlier refusal, and that record can last as long as a day on this machine. Let at least ten minutes pass since the last check, then launch Claude Code again. To turn the memory of refusals off, use this environment variable:

```bash
export CLAUDE_CODE_SKIP_MODEL_ACCESS_MEMORY=1
```